**Where do the client classes live in the Anthropic Java SDK?**

*New to this SDK. My IDE can't resolve `AnthropicClient` or `AnthropicOkHttpClient`. What import prefix am I missing?*

Look under `com.anthropic.client` and `com.anthropic.client.okhttp`. Those two packages of the Anthropic Java SDK supply the client types `AnthropicClient` and `AnthropicOkHttpClient`:

```java
import com.anthropic.client.AnthropicClient;
import com.anthropic.client.okhttp.AnthropicOkHttpClient;
```

The SDK organizes its types by package, and the client packages are separate from the ones that hold request and response types. A program that calls the Claude API therefore imports from more than one prefix: the client comes from the two packages above, while non-beta message types such as `MessageCreateParams` come from `com.anthropic.models.messages`.